The 8am MyCase plugin for Claude lets attorneys and staff work with their MyCase practice data by asking in plain language. MyCase is 8am's legal practice management software. Through the plugin, a user can have Claude look up a matter, summarize a case, check tasks and deadlines, review the calendar, and find and read case documents. Document text extraction and document content search depend on the firm's MyCase plan.